Custom tools are user-defined tools that Claude Managed Agents (beta) supports in addition to its built-in ones. The developer's application runs a custom tool separately and returns the result to Claude, which uses it to continue the task. They are not the route for tools that an MCP server offers. To give an agent those tools, use the MCP connector instead of defining them as custom tools.